"Concrete rubric, not vibes" is a design rule for an LLM judge, the model that scores outputs in a Claude Platform eval. It has three parts. The judge is given specific checkable properties in place of the question "which is better?". Candidate text is handled as untrusted data, never as instructions. The judge's reply uses structured output, which makes the parse deterministic.